To confirm that a Claude model takes the code execution tool before adding it to a request, a client could fetch the model's record from the Models API:

```
GET /v1/models/{model_id}
```

From October 6, 2026, the value to read in that response was `capabilities.server_tools.code_execution`. A shorter path with the same last word, `capabilities.code_execution`, covered a separate matter, namely whether code is able to call the request's other tools. Reading the shorter path for this check answers the wrong question.